A team whose chat, storage or office tools differ from the pre-configured ones can still run the workflows of the legal plugin in Anthropic's knowledge-work-plugins repository, because any MCP server in the relevant category works. The `.mcp.json` file sets up specific MCP servers in advance, yet the workflows themselves name categories (cloud storage, chat, office suite and so on) and not products. CONNECTORS.md, the plugin's connector guide, calls this design tool-agnostic.